**Q: After applying the runner egress rule on my Claude Code self-hosted runner, my lifecycle hook's network calls and SSH clones broke. Shouldn't they go through the Agent Proxy?**

They don't. A lifecycle hook's own network calls, SSH clones, and pushes that the runner makes with your own git credentials all skip the self-hosted Agent Proxy. They run as the runner's user, so the egress rule blocks them. You can open a host for them, but sessions also run as the runner's user, and any host you open becomes reachable by sessions too. One kind of git traffic is different: fetches from Anthropic-managed git at the Anthropic API can go through the proxy, unless the runner registers directly with Anthropic.